**Why an SDK agent works the way Claude Code does**

Evaluate the prompt, call tools to act, take in the results, and go around again until the task is finished: an agent started from application code follows this cycle just as Claude Code does. The match exists because only one loop is involved. Starting an agent with the Claude Agent SDK, in TypeScript or Python, runs Claude Code's own execution loop.